Samuel manages a team building a weather dashboard. His engineers have been running several Claude Code instances at once for a quarter, and his only evidence that it helps is that people seem busy. He wants numbers.

Parallel sessions in Claude Code, full instances each working a separate task in its own Git worktree, can be measured with early and late signals.

The leading indicators are concurrent sessions per engineer while review quality holds, counted from the OpenTelemetry export, and the share of the day spent steering rather than waiting.

The lagging indicator is changes merged per engineer per week, read alongside the rework rate, which is determined from the PR history.

Samuel keeps both qualifiers in his report: session counts appear with review quality, and merge counts appear beside the rework rate.